**Reviewing a runbook for self-hosted Claude Managed Agents. Step 1 sets `serve: false` under `risk_detection` and applies it. Step 2 resumes the paused agents in the console. Any objections?**

Swap the steps. After risk detection is turned off on the server, the console can't resume agents that were paused, so step 2 wouldn't work as written.

The corrected order:

1. An administrator clicks **Resume** on the page of each paused agent that should run again.
2. Set `serve: false` under `risk_detection` in the settings file.
3. Apply the change.

Add a caveat to the first step: resuming doesn't bring back the sandboxes that the pause ended.